A solo planner who uses no private fund platform at all opens her prep document and finds no mention of such investments, not even a note that something is missing. She asks whether a step failed. It didn't. The `/pre-meeting` skill in Anthropic's Claude for Financial Advisors plugin treats its held-away alts check, a light read of an alternative investments platform, as optional, so its absence isn't a gap. When no such platform is read in the check, the skill tells Claude to omit the line entirely. That applies in two cases: no alts platform is connected, or the only one connected is a platform whose holdings the prep doc already reads. In both, there is no "pending" marker and no sentence saying that no platform is connected.